A user who has read-only rights in Agility remains read-only when working through an AI assistant, because the assistant's access is inherited from that user's existing account. Sign-in happens through OAuth 2.0 against that same Agility account, and no escalation past the permissions it grants is possible. This is how the Claude marketplace listing describes authentication and permissions for the Agility CMS MCP server.